Click analytics in the Linkly connector for Claude come in several forms. Linkly, a link-management and analytics platform, makes time-series click data available through the connector, along with breakdowns by three dimensions: country, device and referrer. Raw exports are offered as well. Claude reads this data from within the user's authenticated Linkly workspace.